**Q: What problems does Badger AI say it gets rid of?**

Badger Maps names three in its Badger Maps (Standard) listing in the Claude marketplace: reps planning routes by hand, hours of admin work after a long day in the field, and follow-ups that fall through the cracks. The company calls this "the old way of field sales" and claims that Badger AI, the AI layer of its field sales platform, "eliminates all of it." That is the vendor's own claim about its product. The features it presents alongside the claim are the AI Route Planner, Automated Follow-Up Emails and Automated Scheduling Emails.